**Troubleshooting: A Claude Agent's Eval Scores as Though Its Memory Store or Tool Does Nothing**

*Symptom.* An eval of a Claude-powered agent depends on some mechanism, such as a memory store the agent writes to, a tool it should call, or a file it should read. The baseline results look as if that mechanism has no effect, and many cases score zero.

*First response.* Check the wiring before concluding that the model can't do the task. Work through the following causes before round 1 of hill-climbing (the loop of running the eval, changing the app and running again).

**1. The mechanism is not connected.** Run a one-off end-to-end probe. For a memory store, write a value and read it back through the same path the eval uses. For a tool, confirm that it actually appears in the agent's tool list. No score is trustworthy until this probe passes.

**2. The zeros come from the harness.** Go through every zero-scoring baseline case and classify it as either a harness error or a grader verdict. The evidence is wherever the runner records failures: a per-case error field or an errors sidecar file. Cases that turn out to be harness errors are removed from the scored denominator before the first round.

**3. The grader is looking in the wrong place.** For each grader that a gate depends on, confirm that it reads the artifact the agent really writes. Also confirm that nothing outside the fixture (the case's controlled setup) can flip its verdict. Host repo state, pre-seeded files and the wall clock are the things to rule out. A grader that escapes its fixture ends up measuring the environment and says nothing about the agent.